**Reaching feedback staff in more countries**

Bringing a shared Claude Project to feedback staff in more countries was the plan for turning a humanitarian test of Claude into a real rollout. The project was meant to hold grading guidance and standard prompts so staff would not build the setup themselves. This plan belonged to Prosper Global and concerned its Community Accountability Reporting Mechanism (CARM). The Claude customer story about the organization describes it as the step coming next, not as something already finished.